# Troubleshooting: Questions About Your Personal Data and Claude Training

These entries follow Anthropic's guidance for consumer products (Claude Free, Pro and Max, and Claude Code on accounts from those plans).

**Situation: You wonder how information about you could be in training data at all.**
Personal data may appear in any of four sources: the public Internet, datasets that third-party businesses supply under commercial agreements, contributions from users or crowd workers, and chats or coding sessions that users allow Anthropic to use to improve Claude. Anthropic does not actively set out to use personal data for training. Inclusion can be incidental, because so much Internet data relates to people. Such data is used only to help models learn about language and how to understand and respond to it.

**Situation: You want a copy of your data, want to object, or want it deleted.**
Anthropic's Privacy Policy explains these three rights, including as they relate to training activities. The Trust Center and the Privacy Policy tell you how to contact Anthropic about a privacy topic.

**Situation: Your request concerns the training dataset.**
Anthropic makes every effort to respond, but it warns that these rights are limited and that the process for acting on training dataset requests is complex.

**Situation: Your data reached Claude through a business that uses Anthropic's Commercial Services.**
Where Anthropic processes personal data on behalf of a commercial customer, it acts as a data processor and its Privacy Policy does not apply. The commercial customer is the controller in those cases. Review that customer's policies to learn how it handles your personal data.